Tokens for third-party services are not needed while an agent is still being designed in Claude Managed Agents. If the job names GitHub or Slack, onboarding suggests the matching MCP server and notes the credential it implies, but collection waits. All credentials are gathered once, when the session (a run of the agent) is set up, and a smoke test exercises them there. The call at which they bind is `sessions.create()`.